**Inheriting Someone Else's Claude API Cost Report: A Reading Guide**

Suppose a colleague ran `/claude-api cost-optimize` on a service, then moved to another team and left you the report. Its parts always come in the same order, so you know where to look:

1. Scope, quality bar, baseline, platform, and pages fetched with dates
2. Token profile
3. Ranked shortlist
4. Proposed changes
5. Levers skipped and why
6. Next step or approvals needed: a measurement budget ask, an eval prerequisite, or "no changes recommended"

Begin with part 1. It holds the assumptions that the rest of the plan depends on, and the fetch dates show when the reference pages were read. Two pages must be on that list, because the workflow requires both before any saving is sized: Anthropic's Pricing page and the platform guide "Optimizing for cost and intelligence". If you redo the arithmetic, take per-model prices from the live Pricing page again, never from rates you remember.

In part 3, read the caption: "ranked by savings ceiling, not application order." A lever (one way of cutting cost) that sits in the top row has the largest potential saving. Its position says nothing about when its diff goes in, and the caption is there to prevent that misreading. Each chosen lever in the plan also carries its measured expectation.

Check part 5 before proposing an idea of your own. The plan records every lever that was deliberately passed over and the reason, including levers dropped for platform availability. That record exists so that a successor like you does not argue the same decisions a second time.